**Q: Update type names for the Claude Science SSH setting and the scientific model endpoints setting?**

In the Compliance API, the Claude Science SSH hosts setting is `claude_science_ssh_hosts_enabled`, and the scientific model endpoints setting of the standalone Claude Science desktop app is `claude_science_scientific_model_endpoints_enabled`. Both appear as entries in the `updates` array of a `ClaudeOrganizationSettingsUpdated` activity, which you retrieve with `GET /v1/compliance/activities`. Each records that the setting was changed for the organization.

```json
[
  {
    "type": "claude_science_ssh_hosts_enabled",
    "previous_value": false,
    "current_value": true
  },
  {
    "type": "claude_science_scientific_model_endpoints_enabled",
    "previous_value": null,
    "current_value": true
  }
]
```

For both types, `current_value` and `previous_value` are optional and hold a boolean or null, so these entries report on/off values and not lists of hosts or endpoints.